A reviewer at an esports tournament organizer blocks a change: the certificate for Claude's bracket-management tools says nothing about being meant for servers. The author replies that the certificate has no purpose list at all. Who is right?

The author is. On an MCP tunnel in Claude Enterprise, a server certificate that you issue faces a conditional rule about `ExtendedKeyUsage`, the extension that lists a certificate's permitted purposes. If that extension is present, `serverAuth` must be among its values. A certificate that omits the extension has no `serverAuth` requirement to meet.

The reviewer's check becomes two steps. First, see whether `ExtendedKeyUsage` appears. Second, if it does, confirm that it includes `serverAuth`. The case to reject is a certificate that has the extension but lacks that value, and the fix is to reissue it with `serverAuth` included.